Fewer API calls, higher task completion rates, a better user experience, and fuller use of modern LLMs' ability to understand error messages are the four gains claimed for one change to the Model Context Protocol (MCP). Retries drop because models fix their input after the first error, and users see reduced failures and quicker results without having to step in. The change is returning tool validation failures as Tool Execution Errors, visible to the model, as set out in SEP-1303 (2025-08-05).